**Decision guide: which number headlines an eval hill-climbing result?**

After hill-climbing a Claude-powered app on a fixed eval, you report how the winning version compares with the baseline, meaning the starting point. What you compute depends on how the eval cases were divided when the run was set up.

**You used a train/test split.** Train cases are the ones read during iteration, and test cases are scored each round. Put the codebase at the version with the winning test result. The headline is the difference in test score from baseline to winner. No new run is required for it, since the per-round runs already produced both figures.

**You used no split.** Report the score delta over the whole set, and label it **directional**.

**You used the optional three-way split.** A test slice was held back during the loop. Run it now, at the end, against two versions only: the baseline and the winner. The intermediate variants are not run on that slice.

| Split chosen | Final action | What to report |
|---|---|---|
| Train/test | Reuse the per-round scores | Test delta, baseline vs winner |
| None | Compare over all cases | Whole-set delta, marked directional |
| Three-way | Run the held-back slice on baseline and winner | Test delta, baseline vs winner |

One more check applies if an eval rubric was edited while the loop was underway. Such an edit calls for re-grading everything and measuring how much the grades moved. A decision with the user then follows on whether the earlier rounds remain valid.